Claude's batch worker is what executes server tools for requests submitted through the Message Batches API, the service for asynchronous processing of Messages requests. It does so by running the server-side agentic loop, and this loop is not a separate batch variant: the synchronous Messages API runs the very same one. A batched request that uses tool search or an MCP connector therefore goes through the loop that a developer already knows from synchronous calls.